Developer experience and developer productivity groups are where the teams that manage Claude Code tooling and adoption tend to sit, according to Anthropic's article "How Claude Code works in large codebases," published May 14, 2026. Anthropic describes this function as the one typically responsible for onboarding new engineers and for building developer tooling. The statement is a tendency Anthropic observed at the time of writing.